"Be the person people ask" is the Claude Code champion behavior that covers how to answer colleagues. A champion is the engineer helping a team adopt Claude Code, and when someone asks how a result was achieved, the champion replies with the actual prompt that was used. The colleague can then apply it directly to their own task. A concrete, runnable example removes the gap between curiosity and a first successful use, which is where most adoption efforts stall.